**Finding which connector asked for permission**

Omar administers Cowork for a property management company and wants to know which connectors staff approve most. His query for the server name returns empty results.

In Cowork's OpenTelemetry monitoring (Team and Enterprise plans; Claude desktop app 1.1.4173 or later for sessions on a user's computer), the `tool_decision` event records each tool permission decision. The names Omar needs are inside `tool_parameters`, a JSON string of tool-specific parameters that includes `mcp_server_name` and `mcp_tool_name` for MCP tools such as connectors.

Content capture decides which content events carry beyond metadata. When it doesn't include `toolDetails`, `tool_parameters` can be absent, and those two names with it. Omar reviews **Content capture** under **Organization settings > Data and privacy > Monitoring**, saves, and starts a new session, because running sessions can keep the old configuration. His query must also parse the JSON string.